A tech lead reviewing a pull request for a music-lesson app notices that a teammate has put every Zoom credential into the mobile client's configuration. One of them does not belong there. The Video SDK environment variable reference in the Zoom plugin, a partner-built Claude plugin in Anthropic's knowledge-work-plugins repository, lists `ZOOM_VIDEO_SDK_SECRET` as required but "server only". It is used for Video SDK token/signature generation, and the tokens themselves are generated server-side. The value is found in Zoom Marketplace, under the Video SDK app's App Credentials. The lead asks the teammate to move it into the backend's `.env` file:

```bash
ZOOM_VIDEO_SDK_SECRET="your_video_sdk_secret"
```

The client keeps only what it needs to ask for a short-lived token, namely the URL stored in `VIDEO_SDK_TOKEN_ENDPOINT`.